SWE-bench Pro is the public benchmark Anthropic uses to illustrate saturation in its article "How to evaluate new models." On a subset of SWE-bench Pro, Anthropic reported, Claude Opus 5.5 solved 89.9% of tasks and Claude Fable 5.2 solved 93%. The example supports Anthropic's point that advanced models are starting to saturate many benchmarks, so margins between them can't tell the whole story.